**Q: A Smart Report event came back with an empty `products` array. That means no product was analyzed, right?**

It means the opposite. On the `claude_insights_report_triggered` activity in Claude's Compliance API (`GET /v1/compliance/activities`), an empty `products` array indicates that the Smart Report, an aggregate analysis of organization usage, covers all products. When the report was narrowed, the array lists the product surfaces it was scoped to, for example "chat", "cc" or "cowork". The value "cc" stands for Claude Code.

The time window comes from two other optional fields. `start_date` is the first day and `end_date` is the last day of the range the report covers. Both are ISO 8601 dates, and they are given when the range was specified.